JetBrains is a company that builds tools for software developers, among them IntelliJ IDEA, PyCharm and the Kotlin programming language. Anthropic's August 13, 2026 interview article with JetBrains CTO Vladislav Tankov gives the size of its audience as more than 12.5 million active users and says the company serves 88 of the Fortune Global 100.